Marisol manages a regional sales team, and the quarterly review has been moved up to this afternoon. She has her notes ready but needs a complete presentation of about fifteen slides, and she worries about how long an AI tool will take to produce the whole thing.

Claude for PowerPoint addresses that wait. Anthropic's changelog announced that Claude for PowerPoint now builds slides in parallel. Parallel here means that Claude builds several slides at once. According to Anthropic, the result is that a user gets a full deck back sooner.

For Marisol, the practical step is to have Claude for PowerPoint build the entire deck for her review. Because several of its slides are built at the same time, the finished deck comes back faster.